When a thinking-token counter stops moving during a Claude API stream, the pause alone doesn't show that the response is stuck. The estimates that feed such a counter are unevenly spaced, so code shouldn't treat a quiet period between them as a stall. They are the `estimated_tokens` values on `thinking_delta` events, a beta feature switched on with the `thinking-token-count-2026-05-13` header.